In a code review at a museum, a colleague asks why the building's outbound web proxy appears among the tool servers that the collection-search pods may reach, and proposes emptying the whole list.

The list is `networkPolicy.egress.mcpServers` in the Helm chart for an MCP tunnel in Claude Enterprise. On a running stack, the forward proxy's entry there is temporary, so the colleague is right that it should go. Emptying the list is the wrong fix, because only the forward proxy's entry is removed and the other entries stay.

The proxy's lasting place is `networkPolicy.egress.anthropic` in `values.yaml`, which takes its IP ranges and port. Make both edits and apply the change only after the tunnel client's `doctor` check shows that each pod uses the forward proxy, since this change removes the pods' direct route to Anthropic.